# How to review one day of tool and extension activity with the Claude beta Analytics API

The Claude platform's beta organization Analytics API has a separate endpoint for each of connectors, skills, plugins and artifacts. All four report on a given day.

1. **Fetch connector usage.** Get Connector Usage returns per-connector usage and uses cursor-based pagination.

   ```
   GET /v1/organizations/analytics/connectors
   ```

2. **Fetch skill usage.** Get Skill Usage returns per-skill usage, also with cursor-based pagination.

   ```
   GET /v1/organizations/analytics/skills
   ```

3. **Fetch plugin usage.** Get Plugin Usage reports two things per plugin, installs and invocations, and its results are paginated.

   ```
   GET /v1/organizations/analytics/plugins
   ```

4. **Fetch artifact creation.** Get Artifact Activity breaks the day's artifact-creation activity out by MIME type.

   ```
   GET /v1/organizations/analytics/artifacts
   ```

5. **Learn how Claude Code tool decisions are represented.** The API defines `BetaAnalyticsToolActions`, an object with per-tool accepted and rejected counts for Claude Code file modification tools. The counts for a single tool type have their own object, `BetaAnalyticsToolActionCounts`. In it, `accepted_count` is the number of tool proposals accepted, and `rejected_count` is the number of tool proposals rejected.

The units differ from step to step. Connector and skill results are organized by connector and by skill, plugin results by plugin, artifact results by MIME type, and Claude Code action counts by tool type.